**I'm new to these agent examples. I figured the `talent-scan` command in the claude-cookbooks chief of staff agent just gathers market data and leaves the advice to a human. Is that how it works?**

Not quite, because the command asks for advice as well as analysis. After its list of market items to report on, the `talent-scan` prompt in Anthropic's `anthropics/claude-cookbooks` repository tells Claude to weigh in on four hiring decisions:

```
Provide specific recommendations on:
- Senior vs. junior hiring mix
- Remote vs. in-office strategy
- Compensation packages
- Interview process optimizations
```

Two of these are trade-offs: how to balance senior and junior hires, and how to approach remote versus in-office work. The other two concern what compensation to offer and how to improve the interview process. The wording calls for the recommendations to be specific.